One request became enough to both open a Claude Managed Agents session and start its agent loop as of July 22, 2026. The caller supplies `user.message` and `user.define_outcome` events at creation time, with a ceiling of 50, and skips the separate send-events request. The loop starts in that call on the condition that the list is non-empty. The parameter that carries these events on `POST /v1/sessions` is `initial_events`.